**Decision Guide: Does the MeetGeek MCP Server Fit Your Project?**

The questions below compare a project's needs with what MeetGeek's Claude marketplace listing says about the MeetGeek MCP Server.

**Is MeetGeek.ai where your meeting knowledge comes from?** The server gives access to MeetGeek.ai, which the listing describes as an AI-powered meeting assistant that works across major conferencing platforms. By that account it records meetings, transcribes them and analyzes them, so that conversations become knowledge that can be searched and acted on.

**Do you want that material inside your own software?** Developers and organizations are the intended users, specifically those who want to bring meeting data and AI-generated insights directly into internal tools, workflows and applications.

**Are the features you need exposed?** The server covers core MeetGeek features such as full transcripts, summaries, highlights and insights, along with meeting management, detailed metadata, team-level views and recording uploads. The listing says this coverage lets teams automate the workflows that follow a meeting and carry MeetGeek's value beyond its native interface.

**Can you host it and supply a key?** The server is designed for self-hosting and secure operation, and it uses a MeetGeek API key that the user provides.

**Where will the results go?** The listing presents the server as a way to embed MeetGeek's meeting intelligence into three kinds of destination: enterprise systems, automation pipelines and AI-driven products. A team that answers yes to the first four questions and is building one of these matches the use the listing describes.